**Q: Before I compare two variants of our Claude-powered app, is there any reason to distrust the zeros in the eval results?**

A: There is. Some eval harnesses assign a score to an infrastructure failure when you'd expect them to raise an error, so a zero may not be a model failure at all. Open the transcripts of zero-scored cases and look for infra markers: retries exhausted, stall ceilings, or empty outputs. In the `/claude-api hillclimb` workflow, cases with those markers belong in the harness/infra bucket alongside the ones that errored outright, and the remedy is to fix the harness. Timing matters here: decide the rule for handling these scored-in zeros first, and compare the variants' scores only after that rule is set.